Cell fill colors in a discounted cash flow (DCF) workbook stay off unless the user asks for them or specific brand guidelines are supplied. The workbook is written through openpyxl with formulas in place of hardcoded values, and its formula construction and formatting follow the xlsx skill's conventions. These are the model-construction rules that Anthropic's dcf-model skill, in the anthropics/financial-services GitHub repository, sets for Claude.